Spring.new is a platform on which business teams build custom applications by writing natural language prompts, with no coding expertise needed. The platform uses Claude, Anthropic's AI model, running on Google Cloud's Vertex AI. Anthropic's customer story about Spring.new gives the company's size as small, its location as North America and the product it uses as the Claude Platform.